**Q: Any way to check that my capture has thinking in it before I pay for a preserved-thinking replay?**

Yes: count the `thinking` blocks in the captured assistant turns first. The Claude API replay script `drop_block_probe.py` does it for you with `--dry-run`, which prints the number of thinking blocks it will replay:

```text
python3 shared/preserved-thinking-migration/drop_block_probe.py captures/ --dry-run
```

This run also validates the capture and prints the plan, and it sends nothing. The count matters because preserved thinking, on models such as Claude Fable 5.1, only verifies blocks that are sent back against their earlier conversation. If the number is zero, the paid replay would report no breaks regardless of what your code does to history.